**Q: I'm on vacation for two weeks. I assume the only way to stop my Claude Code Desktop scheduled task from firing is to delete it and rebuild it when I'm back?**

You don't need to delete anything. Each scheduled task in Claude Code Desktop has a **Status** control on its detail page, and it switches between Active and Paused. Set it to Paused before you leave to pause the scheduled runs, then set it to Active when you return to resume them. To reach the control, open the **Code** tab, click **Scheduled** in the sidebar (labeled **Routines** if your app shows the earlier name), and click the task in the list.